**"Mandating a format" in Claude app evals**

"Mandating a format" is the error of telling a developer that measuring a Claude-powered application first requires new structure. It takes three forms: insisting on an eval framework, asking for the repository to be reorganized, or requiring inputs in a particular schema. None of these is a prerequisite. An eval consists of input examples, a way to run the app on each one and a way to grade each output, and those parts are shaped to match the code that already exists.